**I'm following the "Define your agent" guide but calling Amazon Bedrock. Can I reuse its agent definition unchanged?**

No. That guide describes the Claude API, and a new agent in Claude Managed Agents on Amazon Bedrock (beta) needs two things that differ.

First, `model` (`Model` in C# and Go) must be the inference profile ID of a Claude model, such as `us.anthropic.claude-sonnet-5-5` in a US region. The ID's prefix determines where the model runs.

Second, the agent needs an IAM role, named in `execution_identity` (`executionIdentity` in Java and PHP, `ExecutionIdentity` in C# and Go). Amazon Bedrock requires this field. The agent's sessions run as that role unless a session names another one, and it needs different permissions from the role that signs your requests.